# Readiness questions before adopting client-side refusal fallback

Client-side refusal fallback is a beta middleware in the Claude SDKs that retries a request on other models after `stop_reason: "refusal"`. Four questions establish whether a project can use it.

**Does the platform support it?**
It is available, as a beta in each case, on Microsoft Foundry, Claude Platform on AWS, the Claude API, Amazon Bedrock and Amazon Bedrock (bedrock-runtime), and both the Google managed and Anthropic managed forms of Claude Models on Google Cloud.

**Is the model supported?**
Twelve models are: `claude-haiku-5-5`, `claude-sonnet-5-5`, `claude-sonnet-5-6`, `claude-opus-5`, `claude-opus-5-5`, `claude-opus-5-6`, `claude-mythos-5`, `claude-fable-5`, `claude-mythos-5-1`, `claude-fable-5-1`, `claude-mythos-5-2` and `claude-fable-5-2`.

**Does the language have the middleware, and under what name?**

| Name | SDK |
| --- | --- |
| `BetaRefusalFallbackHandler` | C# |
| `BetaRefusalFallbackInterceptor` | Java |
| `BetaRefusalFallbackMiddleware` | Python |
| `Anthropic::BetaRefusalFallbackMiddleware` | Ruby |
| `RefusalFallbackMiddleware` | PHP |
| `betaRefusalFallbackMiddleware()` | TypeScript |
| `betafallback.BetaRefusalFallbackMiddleware()` | Go |

Projects built on the Rust SDK or the `ant` CLI won't find it. A PHP project needs one more check, because the middleware handles only Create a Message calls in the beta namespace, and the PHP clients for Amazon Bedrock (`bedrock-mantle`) and Microsoft Foundry don't have that namespace. Those projects implement the retry themselves.

**Where should it be registered?**
On the client. That position lets it see the request before the client for a cloud platform rewrites it. Order relative to other middleware matters too, since a retry goes through only the middleware that was registered after this one.